In a photo library organizer, the lead agent is instructed to add "you have permission to remove duplicates" to every task it hands the cleanup helper. The developer hoped that this sentence would stop the helper's removals from being blocked, yet it changes nothing.

The session uses the `auto` permission policy of Claude Managed Agents (beta, header `managed-agents-2026-04-01`), under which the server can allow or deny a tool call itself. Nothing in a subagent's thread counts as your intent. Your client posts no messages in that thread, and messages from the primary thread's agent (the lead) to the subagent don't count.

Your own `user.message` events are what the server can weigh. Have the app send the photographer's wish to remove duplicates as a `user.message`. Such an event can lead the server to allow a call it would otherwise deny, though it doesn't guarantee approval.